Effort errors under disabled thinking come in two kinds in the Claude API, both 400 `invalid_request_error` responses. The "effort too high" kind is raised by `xhigh` or `max` effort on Claude Opus 5, Claude Sonnet 5.5 or Claude Haiku 5.5, and lowering effort to `high` clears it. The "effort changed" kind is raised when a per-message effort change sets another level during the conversation, and removing the change clears it. Adaptive thinking fixes both kinds. A request gets it by omitting `thinking` or sending `{"type": "adaptive"}`.